"We haven't answered Anthropic yet, so the flagged conversation will wait for us," reasons the on-call developer for a wedding-planning chatbot. He plans to download it once his reviewer is back from leave.

That plan risks losing the content. In the Safety Cases API (beta, part of the Compliance API), a Safety Case from Anthropic lists flagged messages, and each one expires on its own clock. A message read reports the expiry in `content_expires_at`, which falls at most 28 days after the message's own `created_at`:

```json
{
  "created_at": "2026-11-23T17:58:12.482913Z",
  "content_expires_at": "2026-12-21T17:58:12.482913Z"
}
```

An open Safety Case doesn't push that time back, and the message can stop being readable even before it. The developer should read and save every flagged message as soon as the Safety Case arrives, so the reviewer works from the saved copies.